Bigdata.com is a listing in the Claude marketplace, found at claude.com/marketplace/plugins/bigdata. It provides financial news, SEC filings, earnings call transcripts, fundamentals, sentiment, market data and stock research for AI. Bigdata.com's listing says that every answer is cited and that "Every claim traces back to a real source." SEC filings are the reports that companies submit to the U.S. Securities and Exchange Commission.